# Decision Guide: Which Type of Discernment Fits Your Concern?

In the AI Fluency framework, taught in Claude Academy's AI Fluency Framework Foundations course, Discernment means thoughtfully evaluating what an AI produces, how it produces it, and how it behaves. When something about an AI response bothers you, naming the concern tells you which type of Discernment to apply.

| Your concern | Type to apply | What it examines |
|---|---|---|
| "Is this result any good?" | Product Discernment | The actual output: its accuracy, appropriateness, coherence and relevance |
| "How did the AI get here?" | Process Discernment | The way the AI arrived at the output: logical errors, attention gaps, inappropriate reasoning |
| "Is this way of working together helping me?" | Performance Discernment | The AI's behavior within the collaboration, including whether its communication style is effective for your needs |

**Choose Product Discernment** when your doubt is about the deliverable. A wrong fact is an accuracy matter, a passage that doesn't hang together is a coherence matter, and material unrelated to your question is a relevance matter.

**Choose Process Discernment** when you question the path and not only the destination. It applies when a conclusion doesn't follow from the steps before it, when something that deserved attention was overlooked, or when the reasoning doesn't suit the task.

**Choose Performance Discernment** when the issue lies in the interaction. Here you consider the AI as a collaborator and ask whether the way it communicates works for what you need.